A researcher who has used Claude Code heavily for a long time asks for an all-time usage report. She worries that the data will be too large to sit comfortably inside one HTML page.

The session-report skill in Anthropic's anthropics/claude-plugins-official repository has a rule for this case. The report normally embeds the full JSON from its analyzer, `analyze-sessions.mjs`, inside the page's `<script id="report-data" type="application/json">` element. If that JSON is larger than 2MB, the skill tells Claude to trim `top_prompts` to 100 entries and `cache_breaks` to 100 before embedding it.

The skill notes that these two lists should already be capped, so the trimming works as a fallback. It applies only above the 2MB mark, and smaller JSON goes into the page in full.